After a merger, Jonah's IT team supports developers on several clouds, and he has to write one list of the services through which Claude Code may reach Claude. He needs the exact spelling for each.

The managed setting `allowedProviders` (Claude Code v2.1.285 or later) takes an array of these strings:

| Value | Service |
| :- | :- |
| `"anthropic"` | Anthropic API on Anthropic's own host |
| `"bedrock"` | Amazon Bedrock |
| `"vertex"` | Google Cloud's Agent Platform, formerly Vertex AI |
| `"foundry"` | Microsoft Foundry |
| `"anthropicAws"` | Claude Platform on AWS |
| `"anthropicGoogleCloud"` | Claude Models on Google Cloud (Anthropic managed) |
| `"mantle"` | Amazon Bedrock Mantle endpoint |
| `"customEndpoint"` | Anthropic's or a cloud provider's API sent to another host |
| `"gateway"` | A Cloud gateway sign-in |

Each cloud provider's entry means that provider's own service, including its regional, FIPS and private endpoints. For teams on Google's Agent Platform and Foundry, Jonah writes:

```json
{
  "allowedProviders": ["vertex", "foundry"]
}
```